A product manager for a scheduling app inside Zoom worries that a function her product relies on could vanish overnight, and she asks her engineers what warning they would get. According to the Zoom plugin's zoom-apps-sdk migration guide (GitHub repository anthropics/knowledge-work-plugins), Zoom typically deprecates Zoom Apps SDK APIs gradually, in three stages.

First, the API is marked deprecated in the docs. Second, newer clients start returning it in `unsupportedApis`, the list of unavailable APIs on the object that `zoomSdk.config()` returns. Third, the API stops working in future client versions.

The guide's best practice is to check `getSupportedJsApis()` at startup and implement fallbacks:

```javascript
const { supportedApis } = await zoomSdk.getSupportedJsApis();
```

Her engineers can test `supportedApis` for each API they depend on and switch to a fallback when one is missing from the list.